The Model Context Protocol (MCP) Authorization Interest Group has a mission with several parts. It surfaces real-world authorization problems, then decides whether they are worth solving and whether they belong in MCP at all. It also gives authors a reliable place to present work for cross-topic feedback. That work includes SEPs (proposals that go through MCP's SEP process), drafts for the ext-auth authorization extensions, prototypes, and deployment results.